`workflow_run.created` is the Claude Managed Agents (beta) event that announces a new dynamic workflow run in a multiagent session. Its payload has `workflow_run_id`, whose value begins with `wrun_`; `name`, which the model writes or the server assigns; `description`, which is `null` if the workflow supplies none; and `phases`, the phases the workflow declares. A status event for the run comes after it.